Marketplace plugins with no `plugin.json` of their own were affected by Claude Desktop v18.19841.1 (2026-12-01). After that release, a command that the marketplace's entry defines by name could be missing from such a plugin. A plugin author keeps the command by shipping it as a file in the plugin's `commands` folder.